**Why shouldn't my shared Claude API client turn the prefix-check 400 into a generic "try again later" message? It seems friendlier.**

Because that error may be pointing at something your own code did. On Claude models with preserved thinking, altering the system prompt, the tools or an earlier message can invalidate later thinking, and the request then fails the prefix check and can get a 400.

When other people's requests flow through your client, any rewrite you make changes their history, and they might have no way to see or fix that change. A vague message takes away the signal that something was altered. Let the 400 reach them. Should you choose to recover on their behalf, tell them, since their history still holds the change.